An investor relations writer is preparing a letter from the chief executive and asks whether any company has openly said that an AI tool helped polish such a document. Advantage Solutions, a North American retail solutions provider, did so. Claude Cowork, Anthropic's tool that works with local files and completes tasks autonomously for non-technical knowledge work, became part of how Advantage communicates. One instance was the company's first-ever shareholder letter. Dave Peacock, CEO of Advantage Solutions, closed that letter with a public AI diligence statement describing Claude's role in refining it. The disclosure therefore appeared in the letter itself, at the end, where shareholders reading it would see how Claude had been involved. Corporate communications was one of the areas, with workforce operations and finance, where Advantage began deploying Claude Enterprise after its Q1 2026 AI diagnostic.